**Q: With Claude Managed Agents I'm not making the Messages calls myself. How do I choose where the agent's model requests run?**

Pin it on the agent. Setting `inference_geo` in the agent's model configuration fixes the geography that serves model requests for sessions running that agent. The inference geo values are `"global"` (any available geography) and `"us"` (US-based infrastructure only).

If a particular session needs a different geography, override the pin when you create that session.

An agent with no pin follows the workspace's default inference geo, and it does so on each request. This differs from the Messages API, where you send `inference_geo` on individual calls or rely on the workspace default.